**Four items shown before a fix is approved**

Before a user of the Claude for Manufacturing plugin approves a correction, the page lays out four items: the finding, the effect of the fix, the number of records touched, and the values those records would end up with. A skill holding back a change until it gets a yes presents all four together. In the plugin's house artifact style, the panel that holds them is named the proposal block.